**Trading cost for speed in Slack**

When quicker output from Claude in Slack is worth paying more per token, Claude Tag offers fast mode. You switch it on by sending `@Claude !fast` or `@Claude !fast on`, and you go back to standard speed with `@Claude !fast off`. Keep the message to exactly one of those forms. A message such as `@Claude !fast summarize this thread` starts a normal turn, since words other than `on` or `off` turn it into a regular prompt instead of the `!fast` command.